**`validate-store` on a host and on Kubernetes**

`cma-server validate-store` checks the secret manager setup of a self-hosted Claude Managed Agents server, and it has to run where that server runs, with the server's environment. A server installed on a host is checked like this:

```bash
./cma-server validate-store -config /etc/cma-server/config.yaml
```

On Kubernetes, the same command goes into a Job that runs under the server's service account. Success shows in two ways: the last line of output says `pass`, and the exit code is `0`.